**Q: Java backend on Claude Opus 4.6, with hard-coded token thresholds all over. Are those numbers still valid for Claude Fable 5.2?**

Recheck them. For code coming from Claude Opus 4.6 or earlier, the same text can take more tokens on Claude Fable 5.2. Recount your prompts first, then revisit any compaction triggers and the output limit. That limit is `max_tokens` in the Messages API, `maxTokens` in Java and PHP, and `MaxTokens` in C# and Go. If the backend sends images, budget for their higher resolution and token cost on Claude Fable 5.2, and update any code that rescales coordinates.